"version `Qt_5.15' not found" is an error that the Zoom plugin's Qt5 dependencies guide, in Anthropic's knowledge-work-plugins repository, lists among common issues with the Zoom Video SDK on Linux. The guide attributes it to system Qt5 conflicting with the Qt5 bundled in the SDK. Its solution has three parts: remove system Qt5 from the path, ensure that the SDK's Qt5 libraries are found first, and set RPATH, the program's library search path, correctly in CMake.